**Typing "please continue" fails once the session is at `budget_reached`**

*Usually when my Claude Managed Agents session idles I just send another `user.message` event. This time, with the spending cap reached, the request errors. Why?*

The 400 is by design. A session paused at its budget refuses every event that starts new work, and `user.message` is one of them. The error names what is still accepted, the settle events: `user.tool_confirmation`, `user.tool_result`, `user.custom_tool_result` and `user.interrupt`. None of those resumes the session either. Change the budget to a value above the consumed list cost, or remove it with `"budget": null`. Once the update is accepted, the paused work resumes automatically, with no "continue" message needed.